**The Claude Code team's skill chain**

Members of Anthropic's Claude Code team chained skills in their day-to-day work, according to Delba de Oliveira's article of July 22, 2026; chaining means one skill calls another at its end. In the sequence she describes, /code-review hunts for bugs, /simplify cleans up the diff, and a /verify skill confirms end-to-end behavior. A custom /design skill then checks against guidelines in a DESIGN.md file if the change touched UI.